A developer at a clinic software vendor was adding live internet lookups to an assistant built on one of Anthropic's HIPAA-eligible services. His company had signed Anthropic's Business Associate Agreement (BAA), and he assumed every feature he could switch on was covered by it.

That is not how the BAA works. Customers of Anthropic's HIPAA-eligible services who are under the BAA are subject to certain configuration requirements, and there are limitations on which features and integrations are available to them. Web search is the example Anthropic gives: the BAA would not apply to use of the web search functionality. His planned lookup feature would therefore fall outside the agreement if it relied on web search. Before shipping any new feature or integration, he should check it against the BAA's requirements, which Anthropic describes in its article on the agreement.